When `user.interrupt` reaches a child thread with tool calls outstanding, Claude Managed Agents (beta) closes all of them as errors. The thread in this case is a subagent's thread in a multiagent session, blocked on `requires_action`. Each pending call receives an error tool result with the text `"Tool execution was interrupted before completion. Please retry."`. Threads that belong to a dynamic workflow run are handled under the dynamic-workflow interrupt rules instead.